**Worked example: scopes for a Zoom Tasks app**

Suppose a developer is building an app that manages Zoom Tasks from creation to deletion. The granular OAuth scopes reference in the partner-built Zoom plugin for Claude (anthropics/knowledge-work-plugins) gives the scope, meaning the OAuth string listed for an API endpoint, for each step.

1. The app creates a task with `tasks:write:task`. This is the only scope listed for "Create a new task", and no `:admin` form appears.
2. To display work, it lists tasks with `tasks:read:list_tasks` and opens one with `tasks:read:task`. Editing fields needs `tasks:update:task`.
3. People are assigned with `tasks:write:assignees`, looked up with `tasks:read:assignees` and taken off the task with `tasks:delete:assignees`.
4. Collaborators are added with `tasks:write:collaborators`, read with `tasks:read:list_collaborators` and removed with `tasks:delete:collaborator`, which is singular.
5. Discussion uses `tasks:write:comment` to add a comment, `tasks:read:comments` (plural) to fetch a task's comments and `tasks:delete:comment` to delete one.
6. Finally, `tasks:delete:task` deletes the task.

The plain scopes for this app are:

```text
tasks:write:task
tasks:read:task
tasks:read:list_tasks
tasks:update:task
tasks:delete:task
tasks:write:assignees
tasks:read:assignees
tasks:delete:assignees
tasks:write:collaborators
tasks:read:list_collaborators
tasks:delete:collaborator
tasks:write:comment
tasks:read:comments
tasks:delete:comment
```

Every entry except the first is also listed with an `:admin` suffix, for example `tasks:update:task:admin` or `tasks:read:assignees:admin`.